**Nested tool calls in a Messages API trace**

Suppose code running in the code execution tool uses `web_search`. The Claude API places the `web_search` tool span under the code execution tool's span, because a tool span's children are the steps inside that tool use. MCP tools work similarly: the MCP client spans for the call sit under the MCP tool's span. A tool that the API runs without such nesting hangs directly from the OpenTelemetry span of its request, `anthropic.messages.create`.